**Q: My Claude spans show token counts and tool names, but I can't find the prompt or the reply anywhere. Is my exporter dropping them?**

Your exporter is probably fine. Check the `content_mode` setting of the anthropic SDK's OpenTelemetry tracing, which the Python SDK shows in `client.open_telemetry`. A client created with no tracing arguments reports `metadata_only`.

In `metadata_only` mode, spans carry identifiers, timing, token counts, and the names and descriptions of your tools and agents. Prompts and responses are not recorded. A span for `client.messages.create()` therefore has attributes such as `gen_ai.response.id` and `gen_ai.usage.output_tokens`, but no message text. Note that tool and agent descriptions do reach your backend in this mode. SDK tracing is in beta, so span names and attributes can change between versions.